The cache read rate, the charge for tokens read from the prompt cache, is set per Claude model as a fraction of that model's base input price.

| Rate | Models |
| :-- | :-- |
| 2.5% | Claude Fable 5.1, Claude Fable 5.2, Claude Mythos 5.1, Claude Mythos 5.2 |
| 5% | Claude Opus 5.5, Claude Opus 5.6, Claude Sonnet 5.5, Claude Sonnet 5.6 |
| 10% | Other Claude models |

Applied to Claude Sonnet 5.6, whose base input price is $2 per million tokens, the 5% rate gives $0.10 per million cached tokens read.